Before any Claude API call can be moved out of a `limited` cloud sandbox, you need to know which keys are present and which code uses each one. In Claude Managed Agents (beta), a key may sit in an agent prompt, a deployment, a repository, a file or a vault credential. Review the vault credentials for API keys, whichever Claude organization they come from. In the other four places, the searches that surface API keys and Claude Code routine tokens are `sk-ant-`, `claude_code/routines` and `ANTHROPIC_API_KEY`. Then trace every key to its sandbox caller.